# Same view for Claude, different risk for the host

Having Claude write code that calls tools, known as programmatic tool calling, is a general pattern and is not tied to one product. It has three implementations. Anthropic-managed execution is the hosted one. Client-side direct execution and self-managed sandboxed execution both run on the developer's own infrastructure, and this passage compares those two.

From Claude's side the two are alike. The developer supplies a tool for executing code and describes which functions exist in that environment, and Claude calls the tool with code. What differs is where the code goes next.

| | Client-side direct execution | Self-managed sandboxed execution |
| --- | --- | --- |
| Where code runs | Locally in the application, where the functions are defined | In a sandboxed container |
| Isolation | None, since untrusted code runs outside a sandbox | Security restrictions, for example no network egress |
| Extra consideration | Tool calls can be vectors for code injection | Tools that need external resources require a protocol for running calls outside the sandbox |

The client-side route is attractive because it asks for minimal re-architecting and leaves the developer fully in control of the environment and the instructions. Its exposure to untrusted code narrows its use to cases where three conditions hold together: the application can run arbitrary code safely, the smallest implementation is the goal, and Anthropic's managed offering does not fit the need.

The sandboxed route adds restrictions, and they affect the tools as well. A function that queries a remote inventory service cannot reach it from a container without network egress, so that call has to be carried out beyond the sandbox through a protocol the developer provides.